A used-bike marketplace has a pricing assistant that runs calculations in Claude's sandbox using `code_execution_20250825`. The product manager now wants it to look up comparable prices online as well. The developer plans to add the current web lookup tools next to the existing tool entry and ship.

One more edit belongs in that change. In the Claude API, the current web search and web fetch tools (`web_search_20260209`, `web_fetch_20260209`, and later) require `code_execution_20260120` or later as their code execution version. The code execution tool is the feature that lets Claude run Bash commands and work with files in a sandboxed container, and `code_execution_20250825` predates the required version. She updates its entry in the Python `tools` list:

```python
{"type": "code_execution_20260120", "name": "code_execution"}
```

The later `code_execution_20260521` meets the requirement too.